Leila leads the AI center of excellence at an insurer and has a backlog of forty workflow requests from departments whose work she barely knows. She has been trying to build each one in Claude herself.

The champion model changes her job. In a Claude rollout, champions are enthusiastic adopters who help their peers take up the tool. They join the pilot if one is run, test workflows, give demos at workshops, maintain plugins (installable bundles of skills and connectors), and drive adoption inside their own departments.

Champions and power users build the workflows for their teams, so the claims workflow goes to someone in Claims. Admins and rollout leaders such as Leila concentrate on strategy, on selecting the champions, and on enabling them to do the building.